**Go dev here. The tracing examples I've seen pass a Python dict. What do I use in the Anthropic Go SDK?**

Go exposes each OpenTelemetry setting as an `option` function:

- `option.WithOpenTelemetryTracesContentMode()` includes prompts and responses in spans (default `metadata_only`).
- `option.WithOpenTelemetryTracesMaxContentBytes()` changes the per-span content limit (default 0.75 MB).
- `option.WithOpenTelemetryConversationID()` links calls into one conversation. Keep secrets and personal data out, since the ID is exported in both content modes.
- `option.WithTracerProvider()` chooses which tracer provider gets the spans.
- `option.WithOpenTelemetryPropagation()` controls trace context and baggage headers (on by default).
- `option.WithoutOpenTelemetry()` turns spans off for one client.

Passing these tracing options to the client overrides the tracing environment variables as a whole, and nested settings you leave out take their defaults.